**Plugin, marketplace: aren't those just two names for the same thing in Claude Code?**

They are related, but each has its own job. A plugin bundles a set of Claude Code features so that it can be shared. A marketplace works one level up: it hosts and distributes collections of plugins.

Together, the two handle the packaging and distribution of Claude Code's extensions, the features you add to customize what Claude knows, connect it to external services and automate workflows. If your goal is to wrap a feature set into something shareable, you want a plugin. If your goal is to host a group of plugins and distribute them to others, you want a marketplace. Each has a separate guide covering setup instructions, examples and configuration options.